**Why `bill_to: self` can be refused**

Normally a Claude API request is charged to your organization when its body has no `billing_policy`, or when it contains this:

```json
{
  "billing_policy": { "bill_to": "self" }
}
```

For an organization that Anthropic has limited to billing customers, neither form works on a model request. Anthropic applies that limit to some organizations that pass API access on to customers, and each of their model requests has to bill a linked user profile (the record standing for a customer) through Linked billing, a Claude Platform OAuth beta. The refusal they receive otherwise is `linked_billing_required`.